**Q: Was Claude Sonnet 5.5 handicapped by an output limit in Anthropic's coding benchmark? Trying to work out if its gap to Claude Opus 5.5 is real.**

The limit isn't the explanation. Anthropic's internal agentic-coding benchmark of 370 repository tasks used a 128,000-token output cap, and that cap cut off none of Claude Sonnet 5.5's attempts.

With no advisor (a second model that the main one can consult) and each model at its default effort, Claude Sonnet 5.5 at `high` scored 77.8% for $0.33 USD per attempt. Claude Opus 5.5 at `medium` scored 86.6% for $0.84 USD. Claude Sonnet 5.5 therefore trailed by about 9 points at about two fifths of the cost.

One difference in sampling: Claude Sonnet 5.5 ran one attempt per task, while Claude Opus 5.5 at `medium` ran five.